Forty turns into drafting a grant application, a writing assistant on Claude Opus 5.5 is resending a lot of earlier reasoning with every call. Its developer wants to send less of it without the Claude API refusing what remains.

Claude Opus 5.5 has preserved thinking, meaning the API checks replayed `thinking` blocks against the conversation that produced them. The rule for leaving blocks out is that the kept ones must form a contiguous window of the original sequence. With blocks numbered 1 to 6:

```text
3 4 5 6     fine (dropped from the front)
1 2 3 4     fine (dropped from the back)
2 3 4 5     fine (dropped from both ends)
1 2 4 5 6   block 4 fails (gap in the middle)
```

A reorder fails in the same way, on the block after the gap. This allowance covers thinking blocks only; removing already-sent messages is an edit.